A fixed set of 22 detectors cannot anticipate every billing pattern that appears in a claims dump. To look for what D1-D22 miss, the fraud-detection skill in Anthropic's anthropics/healthcare repository adds a follow-up step that runs once a sweep of the claims is finished. The healthcare plugin documents it in the file PROPOSE-DETECTORS.md, under the title "Propose new detectors — close the loop".